Users who view a plugin in the details pane of Claude Code's `/plugin` command see a trust warning, and by default only the standard text appears there. An organization that has vetted the plugins in its internal marketplace can say so in that warning by deploying a string through managed settings:

```json
{ "pluginTrustMessage": "All plugins from our marketplace are approved by IT" }
```

The key is `pluginTrustMessage`, and managed settings such as `managed-settings.json` are its only scope. The text is an addition to the trust warning.